**`skills.sandbox_path.path` in `anthropic_beta_bedrock_agent`**

`path` is an optional string in the `skills.sandbox_path` block of `anthropic_beta_bedrock_agent`, the resource for a Managed Agents agent on Amazon Bedrock in the Anthropic Terraform provider (`anthropics/anthropic`, in public beta). It holds the absolute path of a folder. The value can have up to 1024 printable ASCII characters. It must contain no ".." segment and no template variable. It also can't be `/mnt/memory` or anything under that folder, because sessions write there. The provider's example sets it like this:

```terraform
skills = [{ sandbox_path = { path = "/workspace/skills" } }]
```